**Q: Did Anthropic ever write up what CodeRabbit built with Claude? I'm trying to find out what the piece was about.**

Yes. Anthropic published "How CodeRabbit used Claude to build an agent orchestration system" on May 27, 2026. It belongs to the series "How startups build with Claude," which highlights how startups are transforming their industries with AI. The article covers a layer that CodeRabbit, an AI code review platform, built on Claude. That layer sits between a coding request and the coding agent that would carry it out. Its job is to produce a structured coding plan, which the team can review before any code gets generated.